Claude Tag settings, which govern Claude in Slack, are worth adjusting in four situations: Claude must be on or off in one channel, a workspace's channels should share the same behavior, each channel needs approval before Claude answers there, or the Slack configuration lives in a repository. The Claude Tag API (beta, Claude Enterprise only) makes these changes. A team that already uses Terraform should manage Claude Tag with Terraform instead.